The address mcp.creparser.com is what the component called Creparser Leases connects to. That component is one of a pair, and its companion is lease-abstraction, described as handling the abstraction and review of commercial real estate lease PDFs. Together, the two make up what the Claude marketplace listing shows as included in the plugin named CREparser Lease Abstraction.